Designing a progress display around streamed thinking requires knowing when the text shows up. On Claude Sonnet 5.6 and Claude Opus 5.6, a display cannot count on summary text during a thinking block, because the Claude API sends the summary only once that block finishes. The wait is expected behavior for these two models. It applies to the summarized thinking that a request opts in to through the `thinking` parameter's `"display": "summarized"` setting.

```python
# Anthropic Python SDK: value for the thinking argument
thinking = {"type": "adaptive", "display": "summarized"}
```